**Q: Why use the Intralinks DealCentre AI connector when DealCentre already has a web app?**

The reason given in its Claude marketplace listing is to avoid switching between the two. The listing says that the tools of the Intralinks DealCentre AI MCP (Model Context Protocol) server, taken together, let dealmakers "query, monitor, and drive an active M&A data room from within Claude, rather than switching to the DealCentre web app." M&A stands for mergers and acquisitions. The capabilities behind that claim include asking natural-language questions of the deal's documents, reviewing views and downloads on advisor-side deals, submitting or proposing due diligence questions on buyer-side deals, and creating document requests for missing materials.